**What is the Tinyphone plugin for Claude, and what do I need to run it?**

Tinyphone is a plugin listed in the Claude marketplace. According to its listing, it keeps only the apps you choose on a kid's or a parent's iPhone. Once the plugin is added, you can manage those phones by talking to Claude. The listing states one system requirement: you need Tinyphone for Mac, running on macOS 27. So although the phones being managed are iPhones, the setup depends on having the Tinyphone Mac app on that version of macOS.